A craft brewery has discontinued its subscription box. The developer of its ordering site had uploaded a set of instructions that taught an agent to write tasting notes for the monthly insert, and he now wants that upload gone.

What he uploaded is a custom skill on Claude Platform, and the Skills API operation for removing one is Delete Skill. It uses the `DELETE` method on the skill's own path, `/v1/skills/{id}`. If the tasting-notes skill has the ID `skill_abc123`, the request is:

```http
DELETE /v1/skills/skill_abc123
```

The path stops at the ID. A longer path, `DELETE /v1/skills/{id}/versions/{version}`, belongs to a different operation, Delete Version, which targets one version of a skill. He is retiring the skill itself, so the shorter path is the one that fits.